`anthropic-version` is the HTTP header that states which version of the Claude API a request uses. In the curl example of the Messages API on Microsoft Foundry, it has the value `2026-10-21` and sits next to `Content-Type: application/json`, which marks the request body as JSON. The version is therefore part of the headers on Foundry, not a field in the body.

```bash
-H 'Content-Type: application/json' \
-H 'anthropic-version: 2026-10-21'
```